`toFixed(4)` formats a Claude API input cost estimate to four decimal places for logging in TypeScript. The estimate comes from the `input_tokens` value that `client.messages.countTokens` returns, multiplied by the per-token price, here the $4 per 1M input tokens of `claude-opus-5-6`. In the template literal, the first `$` prints a dollar sign and the second opens the interpolation.

```typescript
const countResponse = await client.messages.countTokens({
  model: "claude-opus-5-6",
  messages: messages, // planned conversation
  system: system, // planned system prompt
});
const estimatedInputCost = countResponse.input_tokens * 0.000004;
console.log(`Estimated input cost: $${estimatedInputCost.toFixed(4)}`);
```